Rosa runs a plant nursery and wants a small Python script that asks an AI model for care tips to print on pot labels. She has never called one from code.

The Anthropic Python SDK (`pip install anthropic`) handles this with a single request to the Claude Messages API. Rosa passes no arguments to `anthropic.Anthropic()`, because the SDK picks up `ANTHROPIC_API_KEY`, or her `ant auth login` sign-in when that variable isn't set. The request names a model, a `max_tokens` value and a list of messages.

```python
import anthropic

client = anthropic.Anthropic()

message = client.messages.create(
    model="claude-opus-5-6",
    max_tokens=1000,
    messages=[{"role": "user", "content": "Write three care tips for a potted fern."}],
)

for block in message.content:
    if block.type == "text":
        print(block.text)
```

Using the file name from the Claude API quickstart, she saves the script as `quickstart.py` and starts it with `python quickstart.py`.